**Q: I use Claude Code's screen reader mode. There used to be a brief pause, with the cursor at the start of a line, before new text was written. It's gone since I updated, and I preferred it. Can I get it back?**

Yes, one setting restores it. Claude Code 2.1.287 (October 1, 2026) changed screen reader mode to write new or changed lines without first pausing with the cursor at the start of the line. To bring the pause back, set this:

```
CLAUDE_AX_PREPARK_MS=50
```

With that value set, screen reader mode pauses at the start of the line again before it writes.